# Briefing: licensing of the product images in the commerce-agents retail storefront

The anthropics/commerce-agents GitHub repository includes a retail example built around ACME, whose products are fictional. Its storefront keeps product pictures in `examples/retail/storefront-web/public/products/`, and a file there named `IMAGE-CREDITS.md` records where each picture came from.

**License status.** Every image in the directory is either dedicated to the public domain under CC0 1.0 or is a public-domain work. The credits table has nine entries. Eight are marked CC0 1.0. The ninth, `AR-2108.webp`, which accompanies the ACME Playroom Solar System Poster Set (4 pc), is marked "Public domain (1880s print, Library of Congress)".

**Why credits exist at all.** CC0 requires no attribution. The file lists sources anyway, for provenance, meaning a record of origin. Four images came from flickr and five from rawpixel. Named creators include Rawpixel Ltd, freestocks.org, L's pets & stuff and Dennis S. Hurd, while four rawpixel entries show a dash in the creator column.

**How the images were chosen.** The set was curated so that no real brand, logo or identifiable person appears in any picture.

**What the images show.** Each picture illustrates the category that a fictional ACME product belongs to and does not depict the product itself. For example, `AR-1002.webp` is a flickr image by Rawpixel Ltd that stands in for the category of the ACME Signature 15-Bar Espresso Machine with Steam Wand, and it should not be read as a photograph of that invented model.